# Decision Guide: Tool, Resource, or Prompt in MCP?

A Model Context Protocol (MCP) server can expose three core primitives: tools, resources, and prompts. MCP clients consume all three. The way to choose among them is to ask who should control the capability.

| Who controls it? | Primitive to use |
|---|---|
| The model | Tool |
| The application | Resource |
| The user | Prompt |

**Choose a tool when the model is in control.** Tools are model-controlled. A capability that Claude should be able to invoke during a conversation, such as editing a document, belongs here.

**Choose a resource when the application is in control.** Resources are app-controlled, and they expose read-only data. Anything that changes data is therefore a poor match for a resource. Once you have settled on a resource, a second question follows, because MCP has two kinds:

- A *direct resource* has a static URI, an address that stays the same.
- A *templated resource* takes parameters, which suits a case where the request must identify which item it wants.

**Choose a prompt when the user is in control.** Prompts are user-controlled. An MCP prompt supplies pre-crafted, high-quality instructions for a common workflow. Document formatting is a typical case: the instructions are written in advance, and the user decides when to apply them.

One MCP server can need more than one primitive. A server for documents might offer an editing tool for the model, a read-only resource for the application, and a formatting prompt for the user.